Someone who wants to see how a retirement plan holds up across many possible outcomes, and how one risk spreads through everything else, can hand that job to Claude Opus 5.5. Along with the stress test, the person receives a working financial model that they can change themselves. Because Opus 5.5 works from nothing more than the uploaded documents and stated inputs, the person should review the resulting strategies with a qualified professional, like a CPA or fee-only financial planner, before changing the plan.